**A colleague told me Claude's token counter ignores context editing and just measures whatever you pass in. True? I want to tune my trigger settings.**

Your colleague is mistaken. The Claude API token counting endpoint supports context management, so it can preview how many tokens a prompt will use after context editing is applied. Context editing is in beta, so use the beta client in the Python SDK and pass the edits you want to test:

```python
response = client.beta.messages.count_tokens(
    model="claude-opus-5-6",
    messages=[{"role": "user", "content": "Continue our conversation..."}],
    betas=["context-management-2025-06-27"],
    context_management={
        "edits": [
            {
                "type": "clear_tool_uses_20250919",
                "trigger": {"type": "input_tokens", "value": 30000},
                "keep": {"type": "tool_uses", "value": 5},
            }
        ]
    },
)
```

Here `clear_tool_uses_20250919` is tool result clearing. Swap in your real conversation for `messages`, vary `trigger` and `keep`, and compare `response.input_tokens`, the count after editing.